**We have a dozen services on the first-party Claude API. Could we move them to Claude Platform on AWS one by one, and what happens to the invoices while we're halfway?**

One by one is fine. The new Claude Platform on AWS organization is independent of your existing Anthropic organization, and the two can serve traffic in parallel. No hard cutover is needed: shift workloads on your own schedule until all traffic is on the new organization.

Billing stays separate during the transition. Services still calling the existing organization are charged under that organization's current billing, which doesn't change. Services already moved are billed through AWS Marketplace under the Claude Platform on AWS organization.